**What the MCP connector removes from your stack**

The MCP connector links the Claude API's Messages API to remote Model Context Protocol (MCP) servers. What it takes away is the separate MCP client: the connection is made from the Messages API without one. It is grouped with the server tools, which run on Anthropic's infrastructure and need no handler code in your application.